**Questions and Answers About the Levels Connector in Claude**

The Levels connector makes a person's Levels health data, including glucose, meals and lab results, available in a Claude chat.

*Is logging limited to food?*
No. In addition to meals, the chat can be used to record sleep, exercise, water, weight and mindful time. Basal body temperature, menstrual flow and notes can be logged as well.

*What can I see about my labs and documents?*
Lab results and biological age can both be viewed, along with summaries of health documents.

*Does it show my program?*
Yes. Your program and habits are viewable in Claude, and so are app insights.

*Can I write to my coach through the connector?*
Coach message threads can be opened and read, but they are read only.

*Can my Coach see or edit my data this way?*
A Coach can use the connector to read data belonging to Clients who have consented. Editing is ruled out in every case: Coaches can never change a Client's data.

*What do explanations of my numbers rely on?*
According to the Levels listing in the Claude marketplace, explanations of your data draw on material that Levels produces itself, namely its blog and its biomarker guides.